A subtitle studio inherited two Python tools that call Claude: a line-shortener built on the Anthropic SDK and a glossary checker that assembles HTTP requests itself. The lead developer wants both to appear inside the studio's existing traces and expected one recipe to cover them.

Linking Claude API spans to your own OpenTelemetry traces depends on the client. With the Anthropic SDK, make the call from within your own span (the trace record of an operation). With raw HTTP or another client, inject the active span's trace context into the request headers, which adds `traceparent`.

```python
from opentelemetry import trace
from opentelemetry.trace.propagation.tracecontext import TraceContextTextMapPropagator

tracer = trace.get_tracer("my-service")

# Line-shortener: SDK call inside your span
with tracer.start_as_current_span("shorten_line"):
    client.messages.create(
        model="claude-opus-5-6",
        max_tokens=1024,
        messages=[{"role": "user", "content": "Shorten this subtitle line"}],
    )

# Glossary checker: inject while its span is active
TraceContextTextMapPropagator().inject(headers)
```

In the first case your span contains the SDK span, which contains the API span. In the second, `headers` is the request's header dict.